**Starting Claude Code so it spawns your own channel server**

To try out a homemade channel, the MCP server that forwards outside events into a Claude Code session, the session has to launch it. For a local server named `webhook` (the sample `webhook.ts`), start Claude Code with the argument `server:webhook` and the development flag, `--dangerously-load-development-channels`. Organizations on Team or Enterprise plans must have explicitly enabled channels, which are a research preview feature.

```bash
claude --dangerously-load-development-channels server:webhook
```